**How to prepare an AWS account for Claude API federation with STS tokens**

With Workload Identity Federation (WIF), an AWS workload proves its identity to the Claude API using a token from the AWS STS `GetWebIdentityToken` API. Three steps on the AWS side come before any configuration at Anthropic.

**1. Turn on Outbound web identity federation.** This flag applies to the whole AWS account and starts out disabled. In the AWS console, open **IAM**, select **Account settings**, and enable it. The Python equivalent with boto3 is:

```bash
python3 -c "import boto3; boto3.client('iam').enable_outbound_web_identity_federation()"
```

Skipping this step makes `GetWebIdentityToken` calls fail with `OutboundWebIdentityFederationDisabledException`.

**2. Allow the workload's role to request tokens.** Attach the following policy to the IAM role under which your Lambda function, EC2 instance or ECS task runs:

```json
{
  "Version": "2012-10-17",
  "Statement": [
    {
      "Effect": "Allow",
      "Action": ["sts:GetWebIdentityToken"],
      "Resource": "*"
    }
  ]
}
```

**3. Copy the STS issuer URL.** Once outbound federation is on, the **IAM > Account settings** page shows a field labeled **Get Token Issuer URL**. Its value has the form `https://<uuid>.tokens.sts.global.api.aws` and belongs to your AWS account alone. To read it from a script:

```bash
python3 -c "import boto3; print(boto3.client('iam').get_outbound_web_identity_federation_info())"
```

Keep that URL at hand, because it is the value you register with Anthropic as the federation issuer. Step 1 comes before step 3 because the console field appears after the flag is enabled.